**`org_directory_sync_add_initiated` and `org_directory_sync_deleted`**

`org_directory_sync_add_initiated` is an activity type in the Claude Compliance API activity feed, which is listed with `GET /v1/compliance/activities`. It arrives as an `OrgDirectorySyncAddInitiated` object and means that setup of organization directory sync was initiated. Its counterpart, `org_directory_sync_deleted`, arrives as an `OrgDirectorySyncDeleted` object and means that the organization's directory sync was deleted. Neither object has fields of its own beyond `type`, `actor`, `id`, `created_at`, `organization_id` and `organization_uuid`.